**`fast_mode`, `thinking.enabled`, `vim.mode` and `agent.name`**

`fast_mode` and `thinking.enabled` are fields in the JSON that Claude Code passes on stdin to a status line script; they say whether fast mode and extended thinking are enabled for the session. `vim.mode` gives the current vim mode, `NORMAL`, `INSERT`, `VISUAL` or `VISUAL LINE`, when vim mode is enabled. `agent.name` holds the agent name when Claude Code runs with the `--agent` flag or has agent settings configured.

```json
{
  "fast_mode": false
}
```